"Cyber at the Frontier, Level 1," a security workshop from Anthropic, is organized in five parts. They are "See what changed," "Know what you have," "Threat model first," "Find and fix" and "Plan your first hour." The first part covers how attackers use AI agents today, why the patch window (the time from a public patch to a working attack) is now hours according to Anthropic, and what AI can and can't do for defenders.